**Q: A new teammate might have forgotten to set the API key variable for our shared MCP server. Is there a quick way for him to tell in Claude Code?**

Have him run `claude mcp list` in his terminal. When the project's `.mcp.json` references an environment variable that he hasn't set, such as `${ROOMS_API_KEY}`, the command shows this warning:

```plaintext
Missing environment variables: ROOMS_API_KEY
```

The warning names the variable he needs. While it's unset, the MCP server is handed the text `${ROOMS_API_KEY}` where an API key should be. He can fix that by setting the variable to his personal key in the shell and then starting Claude Code:

```bash
export ROOMS_API_KEY=YOUR_KEY
claude
```